`allow_fork_prs` is a Claude Code Action setting that must be set to `true` for the action to work on a pull request from a fork. In that case the branch Claude pushes to is a `pr-N` branch in the user's own repository, and the fork's branch is not updated. The action's documentation warns users to keep the `pr-N` branch out of CI that holds secrets.